Two rules govern how a `compaction` block is sent to the Claude API's Create a Message endpoint. It has to open the conversation as the very first block and stay out of any `system` message; breaking this rule yields a 400 coded `compaction_block_misplaced`. Also, only one such block with content may appear in `messages`, and it should be the one most recently returned by the conversation. Including several produces a 400 coded `compaction_block_ambiguous`.